**Verifying the AI diligence statement itself**

An AI diligence statement discloses how AI contributed to your work and how you checked the result. When you create one with the help of an AI tool such as Claude, the last of the four steps is to verify the statement itself, and this step is easy to skip. The statement is a claim about your process, so it has to be accurate. Read it carefully against what happened. If it says you "verified all citations," make sure that is true, and if it says you "cross-referenced with primary sources," confirm that you did so.